The matter-workspace skill in Anthropic's ai-governance-legal plugin (claude-for-legal repository) manages separate folders for client matters, and it lists conflicts and retention among the things it does not handle. It runs no conflicts check: "Conflicts are the practitioner's/firm's job; the intake captures what the user declares." It does not enforce retention either. Closing a matter archives it without deleting it, and retention policy is out of scope.